Picking the right target for a 0.x to 1.x upgrade of the Claude API's Python SDK means finding the newest 1.x release that exists, and not a 2.x release, which belongs to a separate migration. It also means confirming that any 1.x is available at all, so the pin installs. If there is none, no pin should be written. One pip command answers both questions: `pip index versions anthropic`.